**Roll back for skills and uploaded plugins**

**Roll back**, on the **Files** tab of a skill or plugin, restores an earlier version in Claude Desktop 20.10192.0 or later on third-party (3P). Each save of a skill or an uploaded plugin keeps the version it replaces on the device. Claude Desktop retains up to 20 earlier versions per skill or plugin, and fewer if they take up more than 1 GB (200 MB before version 20.24353.0). Deleting the skill or plugin deletes its earlier versions too.